A public library sorts patrons' purchase suggestions in one long conversation, resending the guidelines and all earlier suggestions with each request. The bill grows with every item, and the developer wonders whether switching models is the fix.

Prompt caching on the Claude API comes first: the repeated prefix is stored and billed at the model's cache-read price. Anthropic's 20-issue triage job gives the scale per session:

| Model | Without caching | With caching | Saving |
| --- | --- | --- | --- |
| Claude Sonnet 5 | $3.36 USD | $0.57 USD | 83% |
| Claude Opus 5.5 (`medium` effort) | $6.93 USD | $1.02 USD | 85% |
| Claude Sonnet 5.5 | $3.70 USD | $0.51 USD | 86% |

The Claude Sonnet 5 figures were measured with caching off and on. The two 5.5 "without" figures were not separate runs: Anthropic re-priced recorded token counts from 5-minute-cache, no-pause sessions with every input token at the input price.